**Which values of `event.type` does my loop need to match?**

*Q: Writing a display loop in Python over `client.messages.stream()` with summarized thinking. Which events matter, and where's the data on each?*

For printing Claude's thinking summary and answer, Anthropic's example matches two. A `content_block_start` event announces a new block, and `event.content_block.type` tells you its kind, such as `thinking` or `text`. A `content_block_delta` event carries the next piece of content in `event.delta`.

```python
for event in stream:
    match event.type:
        case "content_block_start":
            print(f"\n[{event.content_block.type}]")
        case "content_block_delta":
            delta = event.delta
            print(delta.type)
```

From there, `delta.type` distinguishes `thinking_delta` from `text_delta`. If you plan to continue the conversation, build the final message with the SDK's helper so that the thinking block's signature is kept.